**Valid tool definition, rejected request**

*Code that ran fine last week now gets a 400 `invalid_request_error` whenever web fetch is in `tools`. Nothing changed on my side. Did I break the JSON somehow?*

Read the error message first. If it says web fetch is not enabled, your JSON isn't the cause. An organization admin can switch web fetch off for the whole organization, and while it is off, a Messages API request that includes the tool fails with exactly that 400 `invalid_request_error`. The switch is on the Capabilities page of the Claude Console, at platform.claude.com/settings/capabilities. Ask an admin of your organization to check it and turn web fetch on. If the feature is meant to stay off, remove the web fetch entry from your request's `tools` array.